**Am I right that the connection test designed by the API Connections - Automations.app plugin only reads data and doesn't write anything?**

That's right. The relevant skill in this Claude marketplace plugin is `api-connection-validation`, and its listing says it designs a bounded read-only API health check. The check verifies four things: the account identity, the approved scopes (the permissions granted to the connection), the selected resources, and a real data response. In other words, the design confirms which account is connected and what it is allowed to access, and it also confirms that the API actually returns data.